**Q: For an added Docker Compose host on our Claude Enterprise MCP tunnel, I assumed I'd pick the container images myself. Which ones do I point at?**

Don't choose them independently. Take the image values, digests included, from the `.env` file of the first host (the one you set up first), along with the tunnel ID and tunnel domain. The added host's `.env` file has this shape:

```bash
TUNNEL_ID=tnl_01...
TUNNEL_DOMAIN=abc123.tunnel.anthropic.com
PROXY_IMAGE=us-docker.pkg.dev/anthropic-public-registry/images/tunnel-gateway@<gateway-digest>
TUNNEL_CLIENT_IMAGE=us-docker.pkg.dev/anthropic-public-registry/images/tunnel-client@<client-digest>
```

Note the pairing: `PROXY_IMAGE` refers to the `tunnel-gateway` image, and `TUNNEL_CLIENT_IMAGE` refers to the `tunnel-client` image. The ID, domain and digests shown here are placeholders for the first host's real values.